A support engineer whose company adopted Claude in Slack early on mentions Claude in #escalations and gets a notice instead of an answer. Her administrator compares channel pages and sees an option on this channel that other channels don't list at all.

That option is **Legacy (disabled)**, a value of the **Claude Tag version** setting on the **Advanced** tab of a workspace's or channel's page in Claude Tag admin settings. It stands for the earlier per-user Claude in Slack. In channels set to it, a mention gets a notice or no reply instead of an answer. The option is listed only on a scope that is still set to it on its own page, which explains why the other channels lack it.

The other values are **New**, which is Claude Tag with bundles, skills, and custom instructions applied, and **Inherit**, which uses the parent's value.